`Callable[[BetaConfirmContext], bool]` is the Python type of the `confirm` approval callable for Anthropic's browser toolset (beta). It takes one context object describing the pending call and returns a boolean: `True` lets the call run, and `False` refuses it.

```python
from anthropic.tools.browser import BetaConfirmContext

def confirm(context: BetaConfirmContext) -> bool:
    return context.member != "javascript_exec"
```

This version refuses `javascript_exec` and approves all other members. The TypeScript SDK counterpart can be written as `async (ctx: BetaConfirmContext): Promise<boolean>`.